A contractor preparing a proposal must show both a function that is already in the repository and one he has yet to write. The html-plan plugin's `doc-code` block, a slice of code, handles each differently.

Existing code is cited with `src` and `lines="a-b"`; `lines="40"` selects one line. The pack tool reads the file under `--root` and stamps the commit when that folder is a git checkout, while `ref="<sha|branch>"` reads it from git. For code that does not exist, the skill says to paste a sketch and include "sketch" in `title`. `lang` picks the highlighting and `start="38"` sets the first line number.

```html
<doc-code src="server/src/mail/send.ts" lines="20-34"></doc-code>

<doc-code title="limits.ts · sketch" lang="ts">
<script type="text/plain">
export async function assertUnderLimit(userId: string) {
  if (await store.countScheduled(userId) >= 50) throw new LimitError(50)
}
</script>
</doc-code>
```